**Claude Code runs plugin language servers over stdio**

Every language server that a Claude Code plugin declares communicates over stdio, and each one must follow the stdout protocol rules. A plugin author can't avoid this by asking for a socket: the value `socket` is accepted in the config, yet the server is run over stdio anyway. Leaving the setting out selects `stdio` by default. The setting in question is the optional `transport` field of a server config under the `lspServers` key in `plugin.json`.